**Recipe: a deployment lookup tool, from declaration to running worker**

This recipe uses the Python SDK with a Claude Managed Agents self-hosted sandbox (beta, header `managed-agents-2026-04-01`). It produces a custom tool, which is a tool executed by your code.

**Declare it.** Add this entry to the agent's `tools`:

```json
{
  "type": "custom",
  "name": "get_deploy_state",
  "description": "Report the deployment state of an internal service.",
  "input_schema": {
    "type": "object",
    "properties": {
      "service": { "type": "string", "description": "The service name" }
    },
    "required": ["service"]
  }
}
```

**Implement it.** Write an async function under the same name, because the declared `name` must match the tool your worker registers. Decorate it with `@beta_async_tool` from `anthropic` and describe the lookup in a docstring.

```python
@beta_async_tool
async def get_deploy_state(service: str) -> str:
    """Report the deployment state of an internal service."""
    return f"{service}: deployed"
```

The function runs on the worker host, where it may call whatever the sandbox is able to reach.

**Prepare the host.** Set `ANTHROPIC_ENVIRONMENT_ID` and `ANTHROPIC_ENVIRONMENT_KEY`, and make sure `/workspace` exists before launch.

**Start the worker.** Import `EnvironmentWorker` from `anthropic.lib.environments` and `beta_agent_toolset_20260401` from `anthropic.lib.tools.agent_toolset`. In this call, `client` is an `AsyncAnthropic` client, and the two environment values come from the variables above:

```python
await EnvironmentWorker(
    client,
    environment_id=environment_id,
    environment_key=environment_key,
    workdir="/workspace",
    tools=lambda env: [*beta_agent_toolset_20260401(env), get_deploy_state],
).run()
```

**If you stop after the declaration.** The worker handles registered tools only. When no worker or client serves `get_deploy_state`, a call to it pauses the session with the stop reason `requires_action`, and the pause lasts until a result is posted.